**Is `multiagent=None` equivalent to passing `None` for one of the keys inside it?**

They have very different scopes. In an update to a Claude Managed Agents (beta) agent, null on the field itself (`"multiagent": null`, or `multiagent=None` in Python) clears the entire `multiagent` block. Null on a setting within the block resets just that setting to its default. In Python:

```python
# Clears the whole block
client.beta.agents.update(agent.id, multiagent=None)

# Resets only workflows to its default
client.beta.agents.update(
    agent.id,
    multiagent={"type": "multiagent_20261001", "workflows": None},
)
```

The second call assumes the stored block is also `multiagent_20261001`, so the update merges. A reset is not the same as off: the default for `workflows` is on, so that call turns dynamic workflows on.